The Token API is one of the components in the Zoom Video SDK iOS architecture recommended by the Zoom plugin, a partner-built Claude plugin in anthropics/knowledge-work-plugins. It is called by the Session Store / Coordinator, the layer that sits between the app's SwiftUI or UIKit interface and the SDK. The Token API then passes the request on to the "Server JWT Signer", a server-side component that signs JWTs (JSON Web Tokens).